After reactivating a video-captioning agent, a developer waits for its half-done batch job to pick up again, and nothing moves. That job is a workflow run, and on a self-hosted Claude Managed Agents server, runs that paused along with the agent remain paused after the unpause. To continue one, the developer sends its session a message asking the agent to resume the run.

The clock didn't stop in the meantime: time spent paused counts against the run's time limit. When a run ends after the unpause, for example by hitting that limit, the agent can begin a turn although nobody messaged it. A developer who doesn't want that surprise should end each session's runs before unpausing and wait until they no longer appear in the list of open runs.